Devan Seamans, Head of Marketing and Technology at YMCA South Australia, said of using Claude: "Hours saved doesn't really capture it." Seamans described now delivering projects that had always been wanted but never had capacity behind them. By Seamans's account, a project that would have taken a week is now feasible in a day, often at a higher quality because Claude holds organisational context built up over months.